Where should the first eval run go when a team migrating a Claude app wants to find the cheapest adequate pairing of model tier and effort? It goes to the top new-generation tier whose cost is plausible, set to low effort. The old model run at low effort sits beneath the grid of candidates and serves as the round-0 diagnostic, while the frontier tier at low effort sits above the grid and is tried only once a fail has occurred. That first run is the entry cell of the model × effort cost walk.